A label such as `model_group (claude-opus-5-5, claude-opus-5-6)` suits a Claude rate limit entry that covers models, while the batch entry should print as plain `batch`, because its `models` value is `null`. One conditional expression produces both results in Python with the Anthropic SDK. The Rate Limits API examples test `entry.models` and join the names only when it holds something:

```python
# entry is one item from client.organization.rate_limits.list()
models = f" ({', '.join(entry.models)})" if entry.models else ""
print(f"{entry.group.type}{models}")
```